On a freshly set-up workstation, Kenji runs a short script that gives Claude Code one prompt to summarize the day's commits and then exits. The summary ignores the formatting instructions he had just added to his claude.ai account as a skill.

Claude Code downloads claude.ai skills in the background when a terminal session starts (v2.1.273 or later). A short non-interactive run can finish before a newly added skill arrives, and a later session downloads it instead. On a machine that hasn't synced the account's skills before, Kenji can set `CLAUDE_CODE_SYNC_SKILLS` to `1`, which makes the run wait for the skill list before it answers the prompt:

```
CLAUDE_CODE_SYNC_SKILLS=1
```

The setting doesn't help sessions that never sync, such as one with only an API key or one in bare mode.